**Is there partial output when a batch request fails?**

*When one request in a Claude Message Batch blows up, can I salvage whatever text was generated? And do I need a special error parser for batches?*

There is nothing to salvage. In the Message Batches API, a failed request receives the result type `errored`, which means that no message was created for it. Invalid requests and internal server errors are among the possible causes. You also aren't billed for a request that ends this way.

As for parsing, the details sit in `result.error` on that request's result, and they follow the API's standard error shape, not a batch-specific format. Read the result's `custom_id`, the identifier you assigned when you built the batch, to learn which of your requests failed.